**What does Claude see if I don't catch anything?**

*Agent SDK custom tool, no try/catch in the handler. It throws. What reaches Claude?*

The raw exception message, and nothing more. In the Claude Agent SDK, custom tools run behind an in-process MCP server. When a handler throws and nothing catches it, that server turns the exception into an error result whose content is the exception's own message. In Python this is the bare `str(e)`, and in TypeScript it is the raw error message.

No context gets attached, so Claude isn't told which request was being made unless the exception text happens to say so. After reading the message, Claude carries on, because an uncaught handler exception doesn't end the agent loop.